A university lab's equipment-booking assistant exposes one function per instrument through the Claude API. To have them all load on demand, the developer wrote a loop that marks every entry in the list the same way. The first request afterward is rejected:

```
At least one tool must have defer_loading=false
```

The loop set `defer_loading: true` on every tool. That flag marks a tool for tool search to load inline, and a Claude API request can't apply it to all of its tools. Remove `defer_loading` from at least one tool and the error clears.

A blanket loop also breaks a second rule, because it catches the tool search tool along with the microscopes and centrifuges. The tool search tool itself must never be deferred, so the loop should skip that entry and flag only the instrument tools.